**No read limit was configured, yet a large thread ended the session**

An operator of a self-hosted Claude Managed Agents server may never have set a cap on event reads and still see a session end when a turn reads a very large thread. A cap applies even without configuration, and its size follows from the container's memory limit. That memory-based behavior is what the default value `0` selects, so writing `0` explicitly doesn't lift the cap. The setting is `limits.max_event_read_bytes`, also available as `CMA_LIMITS__MAX_EVENT_READ_BYTES`.